**`fallbackModel` in Claude Code**

`fallbackModel` names backup models for Claude Code to try, in the order listed, when the primary model is overloaded or unavailable. Claude Code moves to the next available backup and stays on it for the rest of the turn. Each switch costs one turn with a cold prompt cache on the fallback model. The switch is temporary: the following message tries the primary model first again.